List project attachments and List project collaborators are two GET endpoints of the Claude Compliance API that extend a project's path. The first, ending in `/attachments`, lists the files and documents attached to a project. The second, ending in `/collaborators`, lists the users, groups and organization-wide grants on a project.

```
GET /v1/compliance/apps/projects/{project_id}/attachments
GET /v1/compliance/apps/projects/{project_id}/collaborators
```